Up to 2.5 times more output tokens per second are available from supported Claude models to developers who accept premium pricing. The gain is measured in how quickly output tokens are produced, which is relevant to something like an interactive coding assistant whose user watches a long answer appear. Claude Platform offers this speed-for-price trade under the name fast mode.